**Keeping a Google Cloud worker's access narrow**

Least access for a self-hosted Managed Agents (beta) worker on Claude Models on Google Cloud (Anthropic managed) comes down to two decisions. The first is layout: since the role held by the tool-running worker reaches all workspaces in its project, isolation between, say, a search team and a billing team calls for one project each, and so one Anthropic organization each. The second is the role. `roles/claude.user` is sufficient, whereas `roles/claude.admin` also functions but hands the worker organization-level access on top.